The `/explore-data` skill in Anthropic's Data Analyst plugin sets out a five-step procedure for mapping lineage and dependencies in an unfamiliar data environment. Step one starts with the "output" tables that reports or dashboards consume. Step two traces upstream to the tables feeding them. Step three identifies the raw, staging and mart layers. Step four maps the transformation chain from raw data to analytical tables. Step five notes where data is enriched, filtered or aggregated.